Nadia writes billing code at a company that runs its own GitHub Enterprise host. She finished a fix, asked her coding assistant to turn it into a pull request, and got a message about a sign-in instead.

The command that she typed is `/ship` in Claude Code, which opens a pull request, has Claude review the change, and keeps Claude working on it from the session. `/ship` reaches GitHub through the GitHub CLI, `gh`. When its message contains `doesn't show a sign-in there`, the fix on GitHub Enterprise is to sign in from the shell, with her server's name in place of `HOST`:

```
gh auth login --hostname HOST
```

A message that contains `can't tell that the remote` calls for a different step: Nadia pushes the branch and opens the pull request herself. In both cases she then runs `/ship` again with the same arguments.